Gabriel edits a trade magazine. A freelancer sends him a package that is supposed to give Claude the house style guide, a shortcut for headline drafts, and a helper for fact-checking, all at once. He wonders whether he needs IT to set it up.

What he received is a plugin. In Claude Desktop on third-party (3P), users install or upload plugins themselves on the **Plugins** page, unless an administrator has restricted it. One plugin can bundle skills, hooks, slash commands, sub-agents, and MCP servers, which is how a single package covers several jobs.

Because his organization didn't provide this plugin, Claude Desktop may ask Gabriel whether to continue, since a plugin may run code on the device. If the administrator has set `userPluginUploadsEnabled` to `false`, users can't upload plugins or create them with Claude.